`/review-replies` is a slash command in the Windsor.ai for Organic Traffic plugin, listed in the Claude marketplace. It finds Google Business Profile reviews that have no owner reply and drafts replies to them. Publishing comes last and depends on the user: the command posts the drafted replies only after the user has approved them.